# Worked Example: One MCP Tool Call, Request and Result

A traveler asks an AI application for flights from New York to Barcelona. The model calls the `searchFlights` tool on a Model Context Protocol (MCP) server, under protocol version 2026-07-28. The request is a JSON-RPC 2.0 message with the method `tools/call`:

```json
{
  "jsonrpc": "2.0",
  "id": 1,
  "method": "tools/call",
  "params": {
    "name": "searchFlights",
    "arguments": {
      "origin": "New York",
      "destination": "Barcelona",
      "date": "2027-06-15"
    },
    "_meta": {
      "io.modelcontextprotocol/protocolVersion": "2026-07-28",
      "io.modelcontextprotocol/clientInfo": { "name": "example-client", "version": "1.0.0" },
      "io.modelcontextprotocol/clientCapabilities": { "elicitation": {} }
    }
  }
}
```

Three things sit inside `params`. `name` selects the tool. `arguments` holds values that conform to the tool's `inputSchema`, the schema describing its inputs. `_meta` holds the protocol version and the client's capabilities, which every request in this version carries, and here it also names the client under `io.modelcontextprotocol/clientInfo`.

The server replies:

```json
{
  "jsonrpc": "2.0",
  "id": 1,
  "result": {
    "resultType": "complete",
    "content": [
      {
        "type": "text",
        "text": "{\"flights\":[{\"flightNumber\":\"EX101\",\"priceUsd\":640}]}"
      }
    ],
    "structuredContent": {
      "flights": [{ "flightNumber": "EX101", "priceUsd": 640 }]
    },
    "_meta": {
      "io.modelcontextprotocol/serverInfo": { "name": "travel-server", "version": "1.0.0" }
    }
  }
}
```

Reading from the top, `resultType` is present on every result in version 2026-07-28, and its value here is `"complete"`. Flight EX101 at 640 appears twice. The copy in `structuredContent` conforms to the tool's `outputSchema`, the schema describing its outputs. The copy in `content` is the same JSON serialized into a text item, included for backwards compatibility. Last, the result has its own `_meta`, where the server gives its name and version under `io.modelcontextprotocol/serverInfo`.